`/v1/oauth/par` and `/oauth/authorize` are the two endpoints on `https://auth.claude.com` that a pushed authorization request (PAR) uses in Sign in with Claude, which is in beta. Each has a different caller. Your back end posts the authorization values to `/v1/oauth/par`, and the response contains a short-lived `request_uri`. The user's browser visits `/oauth/authorize` after your back end answers the sign-in click with a 302 redirect. The query string of that redirect has two parameters, `client_id` and `request_uri`. No SDK covers `auth.claude.com`, so the back end's call is plain HTTP.